Priya runs operations for a small architecture firm. Her project drawings sit in one place, her own drafts in another, client messages in her inbox and site-team conversations in a chat app, all of them Microsoft products. She does much of her thinking in Claude and wants to reach that material without leaving it.

The Microsoft 365 listing on the Claude marketplace addresses this. It gives access to four Microsoft services directly in Claude: SharePoint, OneDrive, Outlook and Teams. Those four names cover the places where Priya's files, mail and chats are kept, which is why one plugin fits her case.

To get it, she opens the listing at claude.com/marketplace/plugins/microsoft-365 and selects "Add to Claude", a link that opens in a new tab. The listing's own summary reads: "Access SharePoint, OneDrive, Outlook, and Teams directly in Claude".